**`axt-verify` exit status `3`**

Status `3` from `axt-verify`, Anthropic's verifier for the Access Transparency transparency log (beta), means the run could not complete, so run it again. The `run` command saves what it had already verified to the state file. Causes are an `events FILE` event whose index no published checkpoint covered within the wait; network errors, rate limiting or server errors that outlasted the retries; an unexpected response; and a state or `--save` file that could not be written. Once a run has succeeded, escalate a status `3` that persists.